The Samsara MCP plugin gives Claude users a way to review safety and driver records held in their Samsara account. Its Claude marketplace listing names three groups of material: safety events, scores and trends; hours of service status and logs; and driver vehicle inspection reports, abbreviated DVIRs. The review runs on live Samsara data, which the plugin offers in place of exports and spreadsheets.